Check your Go version before building the Claude API's command-line sign-in tool yourself: the minimum is 1.26.11. With that in place, this command installs the `ant` CLI from source:

```bash
go install github.com/anthropics/anthropic-cli/v2/cmd/ant@latest
```

Go puts the executable in `$(go env GOPATH)/bin`. When your `PATH` doesn't include that location yet, extend it:

```bash
export PATH="$PATH:$(go env GOPATH)/bin"
```